How much is offered, how it is paid and when the deal closes all feed an accretion/dilution model. The price can be given per share or as a premium to current. Payment is described by the split between % cash and % stock, along with any new debt raised for the cash part. Revenue and cost synergies come with a phase-in timeline, and transaction fees, financing costs and the expected close date complete the set. These are the deal terms that Claude is told to collect by the merger-model skill in Anthropic's anthropics/financial-services repository.